Which of its calls can a donor-letter assistant make with a charity's credential? The developer, drawing up the routing table for a deployment dedicated to one food bank, needs the exact list.

A customer's OAuth access token from Linked billing, a feature of the Claude Platform OAuth beta that bills Claude usage to the customer, is accepted in just these places:

- `/v1/messages`
- `/v1/chat/completions`
- `/v1/messages/count_tokens`
- the Models endpoints

Drafting letters, counting tokens before sending and looking up models can therefore use the food bank's token. Any request to another endpoint has to be sent as the vendor's operator service account. So does every request the vendor pays for itself, such as free sample letters offered during onboarding, even when it targets an endpoint on the list.